An agent loop on the Claude API spans many requests, and `max_tokens` restricts them only one at a time, as a hard limit on each request's thinking plus text. To give Claude a token figure for the job as a whole, so that it paces its work across the loop, a developer sets a task budget. Claude aims for that number, but it isn't enforced as a ceiling.